The support lead at a garden-design app wants to see which account links are currently live, and an engineer is about to piece a list together from server logs. The Claude Console already shows this for Sign in with Claude (beta). Someone with the Admin role opens the app from the OAuth apps page at `https://platform.claude.com/customers/oauth-apps` and goes to the **Overview** tab. Its **Linked customers** section lists active connections of every type. A sign-in connection, the lasting link between the app and one user's Claude account, appears with the type `individual`. That row doesn't name the user, so the list shows which links are active but not whose they are. To match a row to a person, the admin checks the **User events** tab, which shows a Connection ID for recent sign-ins that have one.